A geometry estimate with `approval.status: draft` is what comes out when Claude models a quoted part for internal estimating. The model is built line by line in a new Autodesk Fusion document, each feature carries a citation of its source, and the document's integrity is checked on both sides of the work. Reading `reference/design-step.md` comes ahead of any CAD call. These instructions define the design step, step 7, of the `rfq-to-quote` skill in Anthropic's Claude for Manufacturing plugin.